**Q: What headers does the endpoint for listing Managed Agents session events take? I assumed the workspace went in the query string.**

The workspace ID goes in a header. The List Events endpoint for Managed Agents sessions (beta, Claude API), `GET /v1/sessions/{session_id}/events`, accepts three headers, each marked optional:

- `anthropic-version`, a string
- `anthropic-beta`, an array of `AnthropicBeta` values
- `anthropic-workspace-id`, a string

The endpoint's query parameters are a different set: the four `created_at[...]` time filters, `limit`, `order`, `page` and `types[]`. None of them is a workspace parameter, so use the `anthropic-workspace-id` header for that value.